`claude_code_default_worker_environment_id` and `claude_code_default_worker_pool_id` are update types returned by the Claude Compliance API endpoint `GET /v1/compliance/activities`. The first means that the organization's Claude Code default worker environment setting was changed, and the second means that its default worker pool setting was changed. They appear in the `updates` array of a `ClaudeOrganizationSettingsUpdated` activity. Unlike the boolean Claude Code settings in the same array, these two have `current_value` and `previous_value` fields that are optional strings or null.